**The working folder of an "Ask the Company" agent**

The working folder holds the reference files that anchor an "Ask the Company" agent in Claude Cowork: the service catalog export, the team directory, the glossary and the "where to find things" onboarding doc. Drag them into one folder and give Claude access to it in the Claude desktop app. Together the files become a routing table that the agent consults before searching anywhere else. An example folder is `Platform / ask-company`, containing `service-catalog.yaml`, `glossary.md` and `team-directory.md`.